To see when a Managed Agents deployment will next fire, read the computed timestamps that come back from `POST /v1/deployments` in the Claude API beta. For `0 9 * * 1-5` in `America/Los_Angeles`, the example lists the UTC times `2026-03-17T16:00:00Z` and `2026-03-18T16:00:00Z`; a small jitter means a run starts at or shortly after its listed time. These appear in `upcoming_runs_at`, which sits with `last_run_at` and the echoed `expression`, `timezone` and `type` inside the response's `schedule` object.